A 400 and a 404 point to different mistakes when a key created for all of a parent's linked organizations (scope `read:org_audit` or `read:compliance_org_data`) selects an organization on `GET /v1/organizations/plugins/{plugin_id}/versions/{version}`. Status 400 results from a malformed value, one that is not a UUID and not an ID prefixed `org_`. Status 404 results from naming an organization outside the children of the key's parent, or one without access to the Plugins API. Both come from the `organization_id` query parameter of Get Plugin Version, a Claude API endpoint for Claude Enterprise organizations.